**Why you might be unable to invite someone to a particular artifact**

If inviting a person by email isn't possible for one Claude artifact, look at what that artifact contains. An uploaded file whose check hasn't finished blocks invitations, and so does a file that failed its check. A connection to other websites has the same effect. You can confirm the restriction in the "Share" menu, which reports it. These limits apply to the beta email invitation feature on Pro, Max, Ultra, Team and Enterprise.